**Q: If I message my Claude Managed Agents session every week, its sandbox stays alive indefinitely, yes?**

No. Sandbox state is kept for 30 days from when the sandbox was created, and activity does not extend that window.

When a session goes idle, Claude Managed Agents checkpoints its sandbox, meaning the filesystem, installed packages and files. Sending a `user.message` resumes it. Once the 30 days have passed, a resumed session starts from a fresh sandbox. Conversation history is separate and is kept until deleted. Have the agent write anything that matters to outputs, which by convention is `/mnt/session/outputs/`.